A value of 1 marks a customer and a value of 2 marks a support agent when a server issues a co-browsing token in the customer support guide of the Zoom plugin for Claude (anthropics/knowledge-work-plugins). The same JSON Web Token also carries `app_key`, taken from `process.env.ZOOM_SDK_KEY`, the user's identity in `user_id` and `user_name`, and the issue and expiry times `iat` and `exp`. In this Zoom Cobrowse SDK payload, the field that holds the 1 or 2 is `role_type`:

```javascript
role_type: role,  // 1 = customer, 2 = agent
```